**When Anthropic's bucket check can't run**

Sometimes Anthropic is unable to run the check behind a customer-owned storage request in Enterprise Frontier Safeguards (beta). The remedy is a retry after a few minutes, followed by a call to your Anthropic account team if nothing changes. This applies both when you activate your bucket's External Storage record through the Claude Admin API and when you attach the bucket to a workspace. The response that signals it has status 503 and carries no `error.details.error_code`.